**Q: How much of ARIA did Claude Code write, and what was left for the humans?**

Idriss Benguezzou and Adam Hnaien both estimated that Claude Code wrote about 80% of the raw lines of ARIA, their factory maintenance system from the Built with Opus 4.7 Claude Code hackathon. They made the domain logic and design decisions by hand. Idriss handled threshold evaluation, the KB schema and anomaly detection because, he said, "you can't prompt your way to knowing what a maintenance technician actually looks at." Adam took on UX, the visual language and ARIA's constellation concept, saying "you can't prompt your way to taste."